**`410 Gone` from an MCP webhook receiver**

`410 Gone` is the status that a webhook receiver returns under SEP-3415 (MCP Events Extension, 2026-10-05) when it rejects a delivery on purpose and does not want another attempt. Typical reasons are that it recognizes the event as stale or as already processed. The MCP server MUST treat `410` as a non-retryable failure for that delivery, the same way it treats `413`. The effect is limited to the one delivery, and the subscription itself is unaffected.